A beekeeping supply shop runs its customer-question bot on a 2.x release of the Anthropic Java SDK. The owner's developer installs every patch as it appears and assumes that this keeps the bot on the most recent revision of the Claude API.

Patches don't do that. Each request to the Claude API uses an API version, and this SDK sends the one that was current when its major version came out. Reaching a newer API version therefore means moving to a new major version of the SDK. The first release to use API version `2026-10-21` was 3.0.0, so the bot gets there by taking a 3.x dependency, for example in Gradle:

```kotlin
implementation("com.anthropic:anthropic-java:3.27.0")
```

Anthropic's guide "Migrating to API version 2026-10-21" explains how to carry out the upgrade.